**`/claude-api api-version` in Claude Code**

`/claude-api api-version` is a Claude Code command that moves Claude API code to API version `2026-10-21`. It was added in Claude Code 2.1.307, released on October 21, 2026, and belongs to the `/claude-api` skill. It is entered in a Claude Code session like this:

```
/claude-api api-version
```

To confirm that the installed release is 2.1.307 or later, run `claude --version`.